**Revoke API Key (Claude API)**

Revoke API Key is a Claude API endpoint, called with `POST /v1/organizations/api_keys/{api_key_id}/revoke`. It turns an API key off for good. The `{api_key_id}` segment of the path holds the ID of the key to turn off. Revocation can't be undone, so a key that goes through this endpoint stays off permanently.

```
POST /v1/organizations/api_keys/{api_key_id}/revoke
```